**Approved, but the safeguards are still off**

A company that receives a positive decision from Anthropic's Verification Portal may expect the program to start working at once. It stays off until the terms are accepted and a workspace has been set up, because the decision only establishes that the company is eligible. This is how Enterprise Frontier Safeguards (EFS, currently in beta) works on Claude Platform, on Claude Platform on AWS and on Claude Models on Google Cloud (Anthropic managed).